During a code review, Grace asks why the team's Model Context Protocol (MCP) server doesn't simply tell clients in its 401 response to request long-lived access. It looks to her like the quickest way to cut down on repeated logins.

SEP-2207, an MCP proposal created on 2026-02-04, explains why it does not require this. OAuth 2.1 Section 5.3.1 says the `scope` attribute in `WWW-Authenticate` indicates "the required scope of the access token for accessing the requested resource." The `offline_access` scope, used to request refresh tokens, represents a client's desire for long-lived access, and the resource does not require it. Listing it in the 401 response would therefore be semantically incorrect, and the proposal says servers SHOULD NOT include it in that header. Grace's team leaves it out. The current MCP specification remains authoritative for requirements.